Describe an idea in everyday words, get a unique and fully functional website within minutes, refine it with an agent, and publish with one click: that is the user workflow in Hostinger's AI builder, as Anthropic's case study reports it. The site arrives with professional copy, optimized layouts and design already in place. Head of Product Dainius Kavoliunas sums up the experience as the "no code, no wait" promise of Hostinger Horizons.